**Path lookups that can send Windows credentials to a host**

Simply looking up a file path that names a network host reaches out to that host, and a Windows machine may hand over the user's credentials during that contact. Claude Code avoids the exposure when Claude tries to publish an artifact from such a path: the file is left unread and nothing gets published. The rule covers automount paths on macOS and Linux, and on Windows it covers `\\server\share` paths outside any mapped drive given to `--add-dir` at startup. The Artifact tool result reports it as `Not published: that file is on a network share`.